"Management expects strong revenue growth" and "Management expects 40-50% revenue growth in FY2025E" describe the same outlook, but only the second carries a figure. Preferring the second form is the point of a rule flagged CRITICAL for initiation reports: state the metric up front instead of making a generic claim. Another illustrative pair sets "Market share increased 3 percentage points to 18% vs. 15% in 2023" against "Market share increased compared to last year". The rule is called "Lead with Numbers" and appears in `task5-report-assembly.md`, the Report Assembly reference for the initiating-coverage skill in Anthropic's anthropics/financial-services repository.